Once Claude can file tickets or edit pages through a connector, it can also overwrite information in that application while acting as a member. A Claude Enterprise organization should therefore treat approval for this write access differently from approval for read access. Putting the decision with whoever owns the risk is the aim, and the role suggested for approving write grants is the data-risk owner that the organization has named for its rollout.